**`ANTHROPIC_FOUNDRY_RESOURCE` beside a Microsoft Foundry key**

`ANTHROPIC_FOUNDRY_RESOURCE` must accompany a Foundry key (`ANTHROPIC_FOUNDRY_API_KEY` or `ANTHROPIC_FOUNDRY_AUTH_TOKEN`) in Claude Code's managed settings when `ANTHROPIC_FOUNDRY_BASE_URL` isn't set there. Without it, Claude Code refuses each request to a Foundry resource once the computer has `forceLoginOrgUUID` or `allowedAdminConsoleOrgUUIDs`, the settings that list your organization's ID. The refusal starts even before a sign-in and applies outside Claude Desktop's sessions. If the Enterprise Admin Console's provider is Microsoft Foundry, use the resource from its **Connection** page, since any other resource gets each Foundry request refused after a sign-in.